Combinations, in a measured latency search on a Claude API workload, are sets of changes switched on together. Each one runs on every configuration carried forward from the earlier sweep, where a configuration is one choice of model, effort and thinking setting. All of the results go into a single table. The reason for running the full grid is that a change measured on one Claude model gives only an estimate of its effect on another model.